The `org:admin` federation rule is the one part of a Claude Workload Identity Federation (WIF) setup that a person has to create in the Claude Console. It has `oauth_scope: org:admin` and targets a service account whose `organization_role` is `admin`. You create it once for each organization. A single trusted workload then uses the rule to manage federation issuers and every workspace-scoped federation rule through the Admin API. Automation has no way to bootstrap this access for itself.